`oidc.user_id_claim` is a setting of the Claude apps gateway, added in version 2.1.312 of Claude Code, Anthropic's agentic coding tool. It lets the gateway identify people by an id_token claim other than `sub`. The Claude Code changelog gives Microsoft Entra ID's `oid` claim as an example of a claim that can be used this way.